**Q: Planning launch day with a customer who owns their bucket. Can my team handle the final check alone, or should I book their time too?**

Book their time, because the check has two halves. For Enterprise Frontier Safeguards (EFS) on Claude Platform, your part comes first: before any real traffic, send test requests through the customer's linked workspace with their user profile ID. Their part is to look in their Amazon S3 or Google Cloud Storage bucket for the new objects. On Google Cloud Storage, they look in the customer's own folders. New objects can take a while to appear, so leave slack in the schedule instead of expecting files the moment the requests finish.